Shortcuts in Claude in Chrome are saved prompts for workflows that have worked well. To create one, click the shortcut icon below a successful prompt, such as a prompt that produces a good Salesforce activity log format. A saved workflow can be given a schedule for when it should run next, or it can be triggered manually by typing "/" and selecting the shortcut. All paid plan users can use Claude in Chrome.